**The workers look alive, `docker ps --filter label=cma-server.sandbox` prints 10 rows, and my agent's tool call is frozen. What's the recovery sequence on self-hosted Claude Managed Agents with Compose?**

Ten containers means that all 10 of the stack's workers are taken, so your session is waiting for one. Free some by archiving sessions you don't use.

In the `docker compose` terminal, print the ID of the session behind each container:

```bash
docker ps --filter label=cma-server.sandbox --format '{{.Label "cma-server.session"}}'
```

In the `ant` terminal, press Ctrl+C to leave the chat. Archive each listed session you don't use, then reconnect:

```bash
ant beta:sessions archive --session-id <session-id>
ant beta:sessions connect "$SESSION_ID"
```

Here `SESSION_ID` holds the ID of your waiting session. Its tool call finishes once a worker takes the session.